**Briefing: the Apollo Skills plugin for Claude Code**

Apollo Skills is a plugin listed in the Claude plugin marketplace, at claude.com/marketplace/plugins/apollo-skills. Its tagline reads "Agent skills for AI coding agents working with Apollo GraphQL tools and technologies," and the longer description on the listing calls it "Apollo GraphQL agent skills for Claude Code." The tagline speaks of AI coding agents in general, while the description names Claude Code as the agent that the skills are for.

*Technologies.* Nine Apollo tools and technologies are named in the plugin's marketplace description, in this order:

1. Apollo Client
2. Apollo Server
3. Apollo Federation
4. Apollo Connectors
5. Apollo Router
6. Rover CLI
7. Apollo iOS
8. Apollo Kotlin
9. The Apollo MCP server

*Topics.* Alongside the named products, the listing gives three subject areas in a single sentence: "Covers schema design, query optimization, and GraphQL best practices." The scope of Apollo Skills is therefore stated in two ways, once as a list of Apollo products and once as a list of kinds of GraphQL work. The first says which tools the skills deal with, and the second says which tasks they address.

*Listing details.* The marketplace page for Apollo Skills offers a "View source" link to the plugin's source, and it showed an install count of 800.